# A skill-creator session in Cowork, stage by stage

This timeline follows the order that the skill-creator skill (anthropics/claude-plugins-official) sets for Claude when it builds a skill in Cowork.

**Running the tests.** Subagents are available in Cowork, so Claude spawns test cases in parallel, runs baselines and grades outputs as in the main workflow. Severe timeout trouble is grounds for switching to one prompt after another.

**Right after the tests.** Claude generates the eval viewer, the page on which a human looks over test results, using `generate_review.py` and not HTML of its own. This comes before Claude evaluates the results or revises the skill. The skill stresses the rule in capitals, noting that the Cowork setup seems to disincline Claude from producing the viewer, and it applies the same rule in Claude Code.

**Delivering the viewer.** Cowork offers no browser or display, so Claude passes `--static <output_path>`, which writes a standalone HTML file in place of starting a server, and offers the user a link to click.

**Collecting feedback.** With no server running, the "Submit All Reviews" button downloads `feedback.json`. Claude reads that file, possibly after requesting access.

**Once the skill is finished.** Only when the work is fully done and the user agrees that it's in good shape does Claude start description optimization. The skill says `run_loop.py` and `run_eval.py` should work in Cowork, since they invoke `claude -p` through a subprocess and need no browser.

**Applying the result.** Claude takes `best_description` from the loop's JSON output, writes it into the SKILL.md frontmatter, shows the user the before and after, and reports the scores.